Chen, a regular contributor to Model Context Protocol (MCP) tooling, has two proposals for the official server catalog: one adds an optional field to the spec, and the other renames an existing field in a way that would break consumers. He wants to know whose approval each one needs. The MCP Registry Working Group (WG) sets authority by decision type. Technical design within scope is settled by WG consensus. Additive spec changes, like his new field, need WG consensus followed by Core Maintainer approval. Breaking or fundamental spec changes, like his rename, need WG consensus, Core Maintainer approval, and wider review on top. Had he proposed that the group take on a new area altogether, that would be scope expansion, which requires Core Maintainer approval.